Rename-and-withdraw is possible but seldom repays the effort, so a harness whose tool keeps its name while its definition changes usually faces a policy choice. The same holds when a connector publishes its tool list again. On the Claude API, Claude Fable 5.1 and other preserved-thinking models tie earlier thinking to the `tools` originally sent. The normal route is to measure the cost and set `prefix_mismatch_behavior` to `"error"` or `"drop_block"`. All of this describes products that cannot use the `inline-tools-2026-09-15` beta, which supplies append-only forms for both cases.